Every call started failing right after a one-line change to the model name in a board-game rules assistant. The same prompts worked before the edit, and the workspace, which is on Legacy ZDR (ZDR is Zero Data Retention), wasn't touched.

One cause to check is whether the new Claude model requires data retention. A Legacy ZDR workspace can use such a model only if Anthropic has authorized the organization to use that model under Legacy ZDR. Without that authorization, requests to the model fail.

Two other kinds of workspace can send them. One is a workspace that uses Enterprise Frontier Safeguards (EFS), the beta ZDR offering for eligible organizations, which writes Sealed Safety Data to customer-owned storage. The other is a workspace on Anthropic-managed storage, where Anthropic stores encrypted copies of prompts and responses.